A site reliability engineer has Claude Code checking a deployment on a repeating schedule in a background session. She attaches to look at progress, finds the prompt idle between runs, and wants to step away without cancelling the next check. Later she will want to end the checks for good.

The repeating runs come from `/loop`, and the next run is a pending wakeup. Claude Code 2.1.295 changed Ctrl+C at the idle prompt of an attached background session so that it leaves a pending `/loop` wakeup alone. Pressing Ctrl+C twice detaches from the session, and the loop keeps running.

Stopping takes a different key. When the deployment is finished and she no longer needs the checks, she presses Esc to stop the loop.